# Break-Even Analysis: When Does Prompt Caching Pay on Claude Fable 5?

Prompt caching charges one price to write tokens into the cache and another to read them back. On Claude Fable 5, base input is $10 per million tokens (MTok). A 5-minute cache write is $12.50 / MTok, a 1-hour cache write is $20 / MTok, and a cache read is $1 / MTok. Writing costs more than plain input, so reuse has to earn the difference back.

Take a 100,000-token reference manual, and assume that the first call writes it and every later call reads it from the cache.

| Calls | No caching | 5-minute write | 1-hour write |
| :-- | :-- | :-- | :-- |
| 1 | $1.00 | $1.25 | $2.00 |
| 2 | $2.00 | $1.35 | $2.10 |
| 3 | $3.00 | $1.45 | $2.20 |

On Claude Fable 5, the 5-minute write is ahead by the second call, and the 1-hour write by the third.

The $0.10 added per row comes from Claude Fable 5's read rate of 10% of base input. That rate differs by model, so the table cannot be reused unchanged:

- **2.5%:** Claude Fable 5.2, Fable 5.1, Mythos 5.2 and Mythos 5.1.
- **5%:** Claude Opus 5.6, Opus 5.5, Sonnet 5.6 and Sonnet 5.5.

Base prices differ too. Claude Fable 5.2 charges $8 / MTok for input, Claude Opus 5.6 charges $4, and Claude Sonnet 5.6 charges $2. One cached read of 100,000 tokens therefore costs $0.02 on Claude Fable 5.2, $0.02 on Claude Opus 5.6 and $0.01 on Claude Sonnet 5.6.